`Query.setPermissionMode()` in the Claude Agent SDK for TypeScript got a new resolved value in version 0.3.332. Its promise now resolves with `{ mode }`, where `mode` is the permission mode now in effect, or with `undefined`. Callers have to allow for both results. The change also affects types: code that holds the returned promise as `Promise<void>` stopped compiling with that release.